**Q: We've seen this exact error a dozen times and restarting always cured it. Why slow Claude Fable 5 down before it restarts the service?**

Because a symptom that looks like a known failure may come from a different cause this time. Restarts, deletes and config edits change system state, so the prompt for Claude Fable 5 can require that the evidence supports that particular action before the command runs. Resemblance to past incidents isn't enough. Add these lines:

```text
Before running a command that changes system state (restarts, deletes, config edits), check that the evidence actually supports that specific action. A signal that pattern-matches to a known failure may have a different cause.
```

The restart isn't banned. Claude Fable 5 is asked to confirm first that the evidence points to a restart as the right step.